**`users.update()` and `users.remove()` in the Claude Admin API (Python)**

These two methods under `client.beta.organization.users` act on an existing member of an Anthropic organization. `update()` takes the user ID and a new `role`, and changes the member's organization role. `remove()` takes only the user ID and removes that member from the organization.

```python
client.beta.organization.users.update("user_...", role="developer")
client.beta.organization.users.remove("user_...")
```

In both calls the ID, which begins with `user_`, is the first positional argument. Python SDK releases from August 26, 2026 on provide the methods.